The Claude Security plugin for Claude Code flags patches whose code has no test coverage. When its independent review marks the patched code as exercised by none of the project's tests, the patch notes that no project test of it was run. In that case the patch's claim that it leaves the code's behaviour otherwise unchanged rests on review rather than on a test run.